**Troubleshooting: problems after rolling back self-hosted Claude Managed Agents**

These entries cover symptoms that can appear when a self-hosted Claude Managed Agents deployment returns to the release that it ran before an upgrade.

**The old release refuses the database.** On 0.18.0 and earlier, this follows either of two events: an agent started a dynamic workflow run, successful or not, or all servers held the `skills.store` setting at the same time, even if it's gone now. The refusal leaves the database unchanged, so you can move on to restoring your backup. Where no run has happened yet, `workflows.enabled` set to `false` prevents the first.

**The old release refuses a beta that clients use.** Releases 0.17.0 and earlier can refuse `self-hosted-2026-12-01`. Remove that beta from your clients while they're stopped.

**The old server won't start.** Look for a setting from a later release. On 0.16.x or earlier, `limits.max_event_read_bytes` and `limits.max_model_request_bytes` are both such settings, and the release doesn't start with either. On old releases later than 0.16.x, you should copy over any value that you raised.

**The deployment stalls.** Check whether it sits behind PgBouncer 1.26 or later in transaction mode. Releases 0.18.0 and earlier can stall in that arrangement, and the fix is to leave transaction mode.

**Sessions fail, end or lose files after a redeploy.** With a redeploy of 0.16.x or earlier, sessions that the new release served can fail or end after the rollback, and their `/workspace` files can be lost. Weigh this risk before you redeploy one of those releases.